**Partway through uninstalling, `cma-egress` pods are still running after I deleted the sandboxes. Is it stuck?**

No. When you uninstall self-hosted Claude Managed Agents from Kubernetes, any `cma-egress` pods stay until the final step. Make sure that you ran the whole first stage:

```bash
kubectl -n cma scale deployment/cma-dispatcher --replicas=0
kubectl -n cma delete sandboxwarmpools --all
kubectl -n cma delete sandboxclaims --all
# GKE only:
kubectl -n cma delete sandboxes --all
```

Keep rerunning `kubectl -n cma get sandboxes,pods,pvc` until the sandboxes, their pods, and their volumes have disappeared. Then finish:

```bash
helm uninstall cma --namespace cma
helm uninstall cma-server --namespace cma-server
kubectl delete namespace cma cma-server
```

The last command removes everything left in both namespaces, including Secrets, so first save any keys and passwords that you need for an outside database.